**Q: Does `isLocalDevMcpEnabled` set to `false` shut off all MCP in Code sessions? And do I need managed servers configured first?**

No to both. In Claude Desktop on 3P, when `isLocalDevMcpEnabled` is `false` and `allowedPluginMcpServers` is unset, Code sessions receive an `allowedMcpServers` list together with `allowManagedMcpServersOnly`. That list admits remote servers and some of your organization's plugins' local servers, so MCP keeps working in part. The policy is produced whether or not `managedMcpServers` is set.

It arrives as Claude Code managed policy: it takes precedence over user and project settings, but a separately deployed Claude Code policy can replace it.